**Why a key config's provider fields lock after a workspace attaches**

Existing encrypted data can only be decrypted with the key config it depends on, so the Claude API treats a config's provider fields as effectively immutable from the moment a single workspace references it. These configs live at the organization level rather than inside a workspace; workspaces attach to them. In the Claude API, such an organization-owned CMEK external key config is represented by the `ExternalKey` object.